# Meeting minutes: order-lookup agent on Claude Mythos 5

**Subject:** A Claude API agent on `claude-mythos-5` that returns schema-shaped JSON (structured outputs) and calls tools marked `strict: true`. Claude Mythos 5 is among the Claude 5.5 and earlier models.

**Item 1: switching to an alias.** Priya proposed a model alias so that the agent would pick up a newer generation without a code change. Tomas pointed out that an alias doesn't move a request with a schema from an earlier model to one later than Claude 5.5. The move requires the later model's name in `model` or in a `fallbacks` entry. *Decision: proposal withdrawn; any upgrade will name the model.*

**Item 2: hiding the refund tool for some customers.** The API compiles schemas into a grammar and caches it. Because the agent's requests use structured outputs and tool use together, a changed set of tools invalidates that cache. *Decision: send one fixed tool set.*

**Item 3: the streaming client.** Mei had drafted handling from the notes on strict tool inputs in Anthropic's Streaming messages and Fine-grained tool streaming pages. Those notes describe later models only, not Claude Mythos 5. *Decision: remove that handling from the draft.*

**Item 4: what stays.** Tomas warned against discarding everything written for later models, since three points also hold for Claude Mythos 5. *Actions:*

- Mei confirms that the agent runs tools only at `tool_use`.
- Mei checks the loop against the Strict tool use warning about when to run tool calls.
- Priya adds handling for the 429 error described under schema compilation.